Which identity touches your bucket and its key when Anthropic works with Enterprise Frontier Safeguards (beta) customer-owned storage on Amazon S3? It's one of the roles from your setup, a principal that lives in your AWS account. Anthropic's own callers are allowed just two calls by the setup files, aimed solely at those roles in the account holding the bucket. The two calls are `sts:AssumeRole` and `sts:SetSourceIdentity`; the S3 and AWS KMS work then follows under your roles.